A support lead at a software company hears that a shared add-on changed last week. He wants to see its history of uploads and then pull up the details of one particular release, or simply the latest.

The beta organization Plugins API on the Claude platform has two endpoints for this:

```
GET /v1/organizations/plugins/{plugin_id}/versions
GET /v1/organizations/plugins/{plugin_id}/versions/{version}
```

List Plugin Versions, the first path, returns a Plugin's versions in newest-first order, so the most recent upload comes at the start. Get Plugin Version, the second path, retrieves a single version. It can fetch a version by its ID, or it can fetch the Plugin's newest version. The support lead can scan the list, pick the release he cares about and request it on its own.